An on-call engineer at a logistics firm is reading the overnight logs of a Windows meeting bot. Each join attempt left a small number behind, 0, 1, 2 or 3, and he has to decide which ones need action.

The Zoom plugin's troubleshooting guide for the Zoom Meeting SDK on Windows explains the four lowest meeting error codes:

- Code 0 is `MEETING_SUCCESS`. The join worked, and nothing needs fixing.
- Code 1 is `MEETING_FAIL_NETWORK_ERR`, a network error. The guide says to check the internet connection.
- Code 2 is `MEETING_FAIL_RECONNECT_ERR`, meaning reconnection failed. The solution is to retry joining.
- Code 3 is `MEETING_FAIL_MMR_ERR`, a multi-media router error. The guide says to contact Zoom support.

He can ignore the zeros, check the connection for the ones, retry the twos, and take the threes to Zoom support.